**Post-mortem exercise: four findings behind a coding agent's poor eval**

Suppose a team builds a bug-fixing agent on the Claude API and gets low scores that shift between runs. Its first theory is that the model cannot do the job. An audit of the harness, the code around the model call, finds four other causes.

**A missing package.** One group of cases failed for every variant tested because a library was absent from the container. Those cases measured the environment. The audit confirmed that the gap was accidental rather than a deliberate obstacle, then checked that all dependencies, fixtures and reachable services the task needs were present.

**A reused working directory.** All trials ran in one checkout. Edits from one case affected the score of the next, the agent could read hints left by an earlier run, and totals depended on the order of execution.

**Noise from the setup.** A stochastic simulator had no fixed seed, and a timestamp-dependent path changed on every run. The auditors also searched for unseeded randomness and for unordered iteration reaching the model or grader, since all four add run-to-run variance unrelated to the agent.

**A tight step budget.** Many remaining failures ended when the agent ran out of steps. Scaffold limits of this kind resemble capability gaps from outside, as do a missing tool, a retry policy that quits early and a template that drops context. To assign the result to the right layer, the team held the model fixed and raised the budget. Holding the scaffold fixed and swapping the model is the mirror experiment; either is worth running where practical.